`resumption-2026-10-08` is the beta header that Resumable Messages require. Resumable Messages are a beta feature of Claude Platform's Messages API that lets a single assistant turn continue across several requests, using a resumption token that the API returns when it pauses the turn. A request carries the value in its `anthropic-beta` HTTP header:

```
anthropic-beta: resumption-2026-10-08
```

Like other beta headers, it gives access to an experimental feature or new model capability before that becomes part of the standard API.